`Voice input is failing repeatedly and has been paused` tells you that Claude Code voice dictation failed three times within 10 seconds. Dictation stays paused until 10 seconds have elapsed since the first of those failures. The usual cause is a host whose microphone or audio stack can't capture audio: a headless server, a remote shell with no audio passthrough, or a denied microphone permission. Confirm that an input device works, fix the underlying problem, and then trigger voice again. Before v2.1.202, only start-up failures counted toward this pause.